During live matches, a cricket commentary bot fires off one-line questions against a large cached squad briefing. Some responses come back with a prompt-comparison object that exists but names no cause, and the developer cannot decide whether to count those as hits or misses.

They are neither. Cache diagnostics on the Claude API compares each request with the one identified by `diagnostics.previous_message_id`, and that comparison may still be running when the response is serialized. This can happen when a response starts very quickly. The result looks like this:

```json
{"diagnostics": {"cache_miss_reason": null}}
```

The value is inconclusive: it shows neither that the request matched nor that it changed. The bot should record the turn as pending, keep passing the latest response `id` forward, and check the next turn. It also differs from `diagnostics` being `null` outright, which is a separate case.